**Replacing a hand-written loop around Claude**

A Claude agent works through a cycle of acting, observing and deciding, known as the agent loop. Writing that cycle by hand shows a developer how each step works, which is why the Claude Platform 101 course starts with the manual version. Once the mechanics are clear, the hand-written code can be collapsed with a feature of the Claude SDK named the Tool Runner.